Claude's OpenTelemetry export, which delivers spans for model requests and tool uses to an observability platform, has stable status on the Claude API, on Claude Platform on AWS, and on Claude Models on Google Cloud (Anthropic managed). Setup involves adding a destination, the configuration that names the platform's OTLP endpoint and how to authenticate with it. On Claude Platform on AWS, you sign in to the Console for this step through the AWS Console.